**Another library already traces my Anthropic SDK calls. How do I switch off the SDK's own spans?**

The SDK's OpenTelemetry spans are on by default, and you can turn them off for a single client. In Python:

```python
quiet_client = Anthropic(open_telemetry=False)
```

Setting the environment variable `ANTHROPIC_OPEN_TELEMETRY=false` is the alternative to doing it in code. For other languages, the option is `openTelemetry` in TypeScript, Java and PHP, and `OpenTelemetry` in C#. Go has `option.WithoutOpenTelemetry()`, and Rust has `.open_telemetry(false)`. This is different from turning off `propagation`, which stops the trace context and baggage headers but leaves the spans in place.